**Moving an agent between clouds: does the beta label change?**

An agent built on the Claude API might later be deployed through Microsoft Foundry, Claude Platform on AWS, or Claude Models on Google Cloud (Anthropic managed). If it depends on sending only new messages plus the previous response `id`, the capability is supported in all four places, and it is in beta in every one of them. That capability is message threads, requested with the `thread` parameter of the Messages API. For Google Cloud, the supported offering is the Anthropic managed one.